**Working directory of Claude Code hook handlers**

Hook handlers run in the current directory, with Claude Code's environment. That directory can vanish, as when another shell deletes a worktree or temp directory mid-session. Command hooks then run from the first of these that still exists: the directory the session started in, the project root, your home directory, or the system temp directory. Claude Code writes a warning that names the fallback directory to the debug log.